**Q: What's the point of taking an AI course? Models and features change, so won't everything I learn go stale?**

The AI Fluency courses at Claude Academy (academy.claude.com) are designed with that concern in mind. They teach mindsets and mental models that are meant to hold up as models and features change.

Three courses show the approach. "AI Fluency: Framework and foundations" teaches collaboration with AI through the 4D framework of Delegation, Description, Discernment, and Diligence. "AI capabilities and limitations" builds an accurate mental model of what large language models can and cannot do. "Building effective human-agent teams", which is in beta, prepares a team for the move from single-player to multiplayer AI. The courses are free and come from Anthropic's education team.